**Post-incident review: a comment lost on the Security posture page in claude.ai**

*What happened.* Tomás held a custom role with **Can manage** on the Security posture page. He cleared an attestation that Ingrid, an Owner, had saved months before he was given access. Ingrid later looked for the comment she had attached to it and found nothing.

*Why he could read her comment.* A member's role has no effect on which comments the page displays. Anyone with **Can view** or **Can manage** sees the same comments as an Owner, including those that colleagues saved and those that predate the member's own access.

*Why he could remove it.* **Can manage** permits clearing attestations, and it permits replacing and deleting comments whoever wrote them. Clearing an attestation deletes its comment, and that deletion cannot be undone. The result would have been identical had Ingrid done the clearing herself.

*Options discussed.* The team compared the three levels of access:

- **Can view** lets a member see the page and nothing more.
- **Can manage** adds attesting and clearing.
- **Owner**, **Primary owner**, or a custom role with **Owner access** adds turning the page off and on.

None of the three allows attesting while withholding the ability to clear. Moving Tomás to **Can view** would have prevented the loss, but it would also have ended his ability to attest, which was the purpose of his role.

*Decision.* Tomás keeps **Can manage**. The team agreed that whoever intends to clear an attestation reads its comment first and checks with its author.